**My Claude agent is too slow. I was just going to start flipping speed settings until it feels snappy. Any reason not to?**

Build an eval first. Several of the speed levers on the Claude API give up capability or cost more money in exchange for speed, and a stopwatch alone will not show you that. Anthropic's latency optimization cookbook advises having a robust eval, meaning a fixed set of scored tasks, that shows how each lever changes overall performance before you apply any of them.

Its own eval scores 154 insurance tasks on four measures: accuracy, time to first token (TTFT, the wait for any response), time to last token (TTLT, the wait for the entire response) and cost per task. With those four, you can look for the fastest configuration that still meets your accuracy bar.